**A monthly spend script stops finding its fields**

A budget analyst's Python script reads the CSV files that he downloads from his organization's **Analytics** page in Claude for Government. One morning it fails because `spend_usd` is missing.

The cause is a breaking change in release 2026.12.16.1, which renamed items in those CSV exports. In the **Credit burndown** file, `spend_usd` became `account_spend_usd`. In `export_info.csv`, `credit_from` became `credit_burndown_from` and `credit_to` became `credit_burndown_to`. He can record the old and new names in the script and switch his lookups over:

```python
RENAMED = {
    "spend_usd": "account_spend_usd",       # Credit burndown file
    "credit_from": "credit_burndown_from",  # export_info.csv
    "credit_to": "credit_burndown_to",      # export_info.csv
}
```

He should also check how the script locates files. The same release gave the **Credit top-ups** download one date in its file name instead of a range, so a pattern that expects two dates needs updating.